Staff at an insurance brokerage carefully labeled their Claude chats, yet the developer's chargeback tool still shows a sizeable bucket attached to no project. She needs to explain it to branch managers.

Her tool reads the Usage and Cost Analytics API, grouped by both project and project tag, which is in beta under the header `analytics-usage-cost-2026-08-24`. In that report, rows with no project ID also have no tag value, and they collect usage such as:

- Usage outside any project, even when the chat or session itself has a tag.
- Usage from products that don't record a project.
- Most usage from before reporting by project became available to the organization.
- Some usage that had no project assigned when it happened, although its session has a project.

These rows are expected, so her tool should display them as unassigned spend.